**`installerOptions` in Zoom Rivet's `TeamChatClient`**

`installerOptions` is the `TeamChatClient` constructor option through which the Zoom plugin's Rivet getting-started pattern configures OAuth installation for a Team Chat app. The plugin lives in the partner-built folder of Anthropic's knowledge-work-plugins repository. In the example the object has two fields: `redirectUri`, taken from the environment variable `RIVET_REDIRECT_URI`, and `stateStore`, taken from `RIVET_STATE_STORE_SECRET`.

```javascript
installerOptions: {
  redirectUri: process.env.RIVET_REDIRECT_URI,
  stateStore: process.env.RIVET_STATE_STORE_SECRET,
},
```